After weeks of retyping separate notes about fonts, colors and animation, a startup's lone frontend developer wants a single block of guidance she can reuse. Anthropic developed one and published it in "Improving frontend design through Skills" on November 12, 2025. The general-purpose prompt, `<frontend_aesthetics>`, runs to about 400 tokens, compact enough to load without bloating context even when loaded as a skill, a document that Claude reads on demand. Anthropic says it dramatically improves frontend output across typography, color, motion and backgrounds. It opens by naming the problem to the model:

```
<frontend_aesthetics>
You tend to converge toward generic, "on distribution" outputs. In frontend design,this creates what users call the "AI slop" aesthetic. Avoid this: make creative,distinctive frontends that surprise and delight.
```

Anthropic built it because specifying each design dimension manually is tedious, and one reusable asset combines the improvements.